**Decoding the blocks in a code execution log**

*I asked Claude to write a script file through the Claude API and dumped the response. I see `text`, `server_tool_use` and `text_editor_code_execution_tool_result` mixed together. What does each mean?*

A response that uses the code execution tool interleaves text with tool blocks, so the mix is normal. The three types you listed break down this way:

- `text` is Claude's explanation.
- `server_tool_use` is what Claude is doing.
- `text_editor_code_execution_tool_result` reports the results of file operations, such as creating, viewing or editing a file.

To learn how the creation of your script went, read the last of these. Code execution runs on Anthropic's infrastructure, so you execute nothing client-side.